An e-commerce catalog tool uses Claude on Google Cloud in two ways. Merchants chat with an assistant during the day, and a batch prediction job rewrites product descriptions overnight. The team also favors one regional endpoint. It wants to know whether all of this can run with retained data kept in its own bucket.

The feature in question is Enterprise Frontier Safeguards (EFS) on Claude models on Google Cloud (Google managed), in beta (Preview), and two limits matter here. EFS doesn't cover batch prediction, so the overnight job falls outside it. Using a regional endpoint requires asking the Anthropic account team first.

The standard EFS regions, each a group of endpoints, are `us` for US multi-region, `eu` for EU multi-region, and `global` for Global. Other EFS limits also apply, and Google lists the models that EFS covers.